The Claude Cowork virtual machine (VM), the isolated environment where Cowork runs shell commands and code on a user's computer through Claude Desktop, starts the first time something needs it. In most cases that moment is when the user opens Cowork. Once started, the VM keeps running until one of two things happens: Claude quits, or the user signs out.